An agent that is able to start workflow runs still needs to be told when to do so. For Claude Managed Agents (beta), that instruction goes in the `system` prompt every time dynamic workflows are switched on through the `multiagent_20261001` block. This Python example sets both together:

```python
agent = client.beta.agents.create(
    name="Contract Reviewer",
    model="claude-opus-5-6",
    system="You review contracts. When you're asked to review more than a few contracts, start a workflow run that reads them in parallel and combines the findings. Review one or two contracts yourself, without a run.",
    multiagent={"type": "multiagent_20261001", "workflows": {"type": "enabled"}},
)
```